The GNU General Public License (GPL) version 3 addresses two threats near the end of its preamble. The first is devices designed to deny users access to install or run modified versions of the software inside them, although the manufacturer can do so; the preamble says this version was designed to prohibit that practice for products for individuals to use. The second is software patents, and the preamble says the GPL assures that patents cannot be used to render the program non-free.